Long-term memory, in Anthropic's commerce agents guide, means the facts that should survive across sessions. It is a system the team builds, with three parts: how facts are stored, written and read. Memory belongs in the company's systems, not in the model. A flat markdown profile works when profiles are small and the agent is the only reader, but most production commerce agents outgrow it. The practical replacement is the database the company already operates, which stays queryable as it grows, supports deterministic behavior on specific attributes, and joins to existing user data.